# How to send the beta flag for an earlier computer use tool version

Claude's computer use tool lets a model operate a desktop through screenshots, clicks, and keystrokes. Its two earlier versions are in beta, so a request that uses one must carry a matching beta value. These steps cover the SDKs and Amazon Bedrock.

**1. Match the value to the version.** Send `computer-use-2025-11-24` with `computer_20251124`, and `computer-use-2025-01-24` with `computer_20250124`. The value goes on every request, not only the first one in an agent loop.

**2. Declare the tool.** A `tools` entry for the 2025-11-24 version looks like this:

```json
{
  "type": "computer_20251124",
  "name": "computer",
  "display_width_px": 1024,
  "display_height_px": 768,
  "display_number": 1
}
```

**3. With an SDK, call through the beta namespace and pass the value.** The option is named `betas`, with these language-specific forms:

- C# and Go: `Betas`
- Java: `.addBeta()`
- Rust: `.add_beta()`

Bash and text editor tools in the same request don't need the header. It is required by the computer use tool alone.

**4. With Amazon Bedrock's InvokeModel API (`bedrock-runtime`), move the value into the body.** That API takes it in an `anthropic_beta` array in place of a header. The relevant fragment of the request body is:

```json
{
  "anthropic_beta": ["computer-use-2025-11-24"]
}
```

**5. Check the platform before reusing a configuration.** Amazon Bedrock accepts `computer_20251124` with `computer-use-2025-11-24` on five additional models: Claude Fable 5.2, Claude Mythos 5.2, Claude Opus 5.5, Claude Sonnet 5.5, and Claude Haiku 5.5. The same model can differ elsewhere. Claude Opus 5.5 on the Claude API accepts only `computer_toolset_20260801` and returns a 400 error for earlier versions.